**Format of `CLAUDE_CODE_GOOGLE_CREDENTIAL_HOSTS`**

*Two hosts, one on port 8443, plus a non-default `universe_domain`. How do I write the value?*

This variable, set in the `env` of the device's Claude Code managed settings, lists your organization's hosts that Claude Desktop 18.57950.2 and later, on 3P with Google Cloud's Agent Platform, should accept in a Google credentials file. Separate hosts with commas, and write any port other than 443 as `host:port`. For a `universe_domain` other than `googleapis.com`, add `sts.` followed by the domain. With placeholder names and a `universe_domain` of `example.net`, the value is:

```
token.example.com,iam.example.com:8443,sts.example.net
```

New managed settings can replace Claude Desktop's policy, including the sandbox, so follow the procedure "Add a key to Claude Code managed settings".